A chat bot for a book club runs on Python's `asyncio` event loop. Whenever it asks Claude for a discussion question, the other members' messages sit unanswered until the reply arrives, because the call blocks the loop.

The Anthropic Python SDK has an asynchronous client, `AsyncAnthropic`, for code like this. The request takes the same arguments as the synchronous one and is awaited:

```python
import asyncio
from anthropic import AsyncAnthropic

client = AsyncAnthropic()


async def main() -> None:
    message = await client.messages.create(
        max_tokens=1024,
        messages=[{"role": "user", "content": "Suggest a discussion question"}],
        model="claude-opus-5-6",
    )
    print(message.content)


asyncio.run(main())
```

Three things change from synchronous code: the import and client become `AsyncAnthropic`, `await` goes before `client.messages.create`, and the call sits in an `async def` function, here started by `asyncio.run(main())`.